**Q: Our workflow installs tools and signs in before the Claude Security action runs. I assume those steps also run for fork pull requests and need guarding?**

Correct. The Claude Security plugin's CI guide points out that your own steps placed before the action run for an external branch too, meaning a pull request branch in another repository such as a fork. It says to give each install or sign-in step this condition:

```yaml
        if: github.event.pull_request.head.repo.full_name == github.repository || !github.event.pull_request
```

The guide also says to leave two GitHub settings off: "Send write tokens to workflows from pull requests" and "Send secrets to workflows from pull requests".